**Pointing a Claude Code workflow at an MCP configuration**

You have an MCP configuration in a file such as `/path/to/config.json`, and you want Claude Code to use it when it runs in a GitHub workflow. The Claude Code GitHub Action receives that location as a CLI argument. Write the file's path into the `claude_args` string of the action step, directly after the flag `--mcp-config`.

```yaml
- uses: anthropics/claude-code-action@v1
  with:
    claude_args: "--max-turns 5 --mcp-config /path/to/config.json"
```